`--url http://localhost:8080` supplies the local target for cloudflared, the component of a Claude Platform MCP tunnel stack (research preview) that connects outbound to the tunnel edge. It goes on the cloudflared service along with `network_mode: "service:mcp-proxy"`. If cloudflared has no local target, callers see HTTP 500 and the cloudflared logs contain `No ingress rules were defined`.